A warehouse operations manager has twelve new hires starting next month and wants them to learn the loading-dock routine through something more engaging than a printed binder. She already does much of her planning in Claude and wonders whether she can start building interactive training from there.

The Articulate plugin, listed in the Claude marketplace at claude.com/marketplace/plugins/articulate, answers that need. Its listing describes it in one line: "Build interactive training right from Claude." The plugin connects Claude to Articulate, where the training outline is created and reviewed, so the work can begin in a Claude conversation. To set it up, she opens the plugin's marketplace page and selects "Add to Claude," which opens in a new tab.